**Q: My inventory script counts one workspace fewer than the Claude Console shows. Is the Admin API out of sync?**

Most likely nothing is out of sync, and the missing entry is your default workspace. The Admin API's List Workspaces endpoint omits it unless the request passes `include_default=true`. Add that parameter and the default workspace is included in the results.

The Claude Console behaves differently. Its Workspaces page (`platform.claude.com/settings/workspaces`) lists the default workspace along with the others, and the **ID** column gives each workspace's ID. Either place works for finding the value to send in the `anthropic-workspace-id` header, which a Developer API key scoped to the organization needs on every Claude API request.